Three details together reroute your troubleshooting when an Enterprise Frontier Safeguards (beta) workspace won't save with your Amazon S3 bucket: no failed checks appear, the error says nothing about Human Review, and a bucket is chosen for Safety Cases and Transcripts. Normally the Claude Console names the failed checks in a dialog, and you repair the cause and resave, going to your Anthropic account team when you can't identify it. "Another organization's External Storage" is the exception to that routine. When all three details match, follow the steps for a refusal under **Safety Case and Transcript storage**.